Downloading one very long cloud Cowork session costs a film studio's export script dozens of requests, each bringing back 100 messages. The developer wants fewer round trips.

One hundred is the default page size of the Compliance API remote session messages endpoint, which Claude Enterprise organizations can use. The `limit` parameter raises it to a maximum of 1,000:

```bash
curl --fail-with-body -sS -G \
  "https://api.anthropic.com/v1/compliance/apps/sessions/remote/cse_01WpQrStUvXyZaBcDeFgHjK6/messages" \
  -H "x-api-key: $ANTHROPIC_COMPLIANCE_ACCESS_KEY" \
  -H "anthropic-version: 2026-10-21" \
  --data-urlencode "limit=1000"
```

Later pages follow the `page`/`next_page` scheme that the remote session list endpoint also uses. A higher `limit` does not guarantee full pages: the response has a size limit, and a page can end early on reaching it. Receiving fewer than 1,000 messages therefore proves nothing about being finished. The script should keep paginating until `next_page` is `null`.